**What to write so that Claude fixes failing checks and answers reviewers**

To have broken CI repaired and review comments handled as they appear, write a Slack message naming the pull request and repository, the action for each event, a request for updates, and the finish line. In Claude Tag, with the GitHub repository granted to your channel by an admin, such a message reads:

```text
@Claude watch your PR #562 in acme/data-pipeline. When CI fails, fix it and push. When a review comment arrives, address it and push. Post here after each push saying what changed and why. Done means CI is green and every comment is addressed. I do the approving and merging.
```

Don't rely on the closing line as a block on merging, since it merely expresses your wish; enforcement comes from branch protection.